`model` is the Claude Code setting that fixes which model every new session uses, so you don't have to pick one with `/model` each time. It takes a model alias or a full model ID and works in any settings file. You can still switch models mid-session. When it's unset, Claude Code uses your account's default model. If your admin set an organization default model to override user selection, you get that model even with `model` set in user, project or local settings.

```json
{
  "model": "claude-sonnet-5"
}
```